**Skill rules and where they apply in a plugin upload**

The skill rules of the Claude Enterprise Plugins API cover two locations: the `skills/` directory and any path that the plugin manifest lists under `skills`. In both, each `SKILL.md` needs valid YAML frontmatter holding a `name` and a `description`, and XML tags such as `<example>` are banned from both values.

```yaml
---
name: changelog-writer
description: Writes a changelog entry from a list of commits.
---
```

Skill names must also be unique, so no two skills in the upload can share one.